# Worked Example: Securing a Ticket-Handling Agent

A shop runs an agent on Claude Managed Agents (beta, header `managed-agents-2026-04-01`) with `claude-sonnet-5-5`. The agent reads support tickets, runs scripts with `bash` in its sandbox, and has a custom tool that cancels orders. One ticket contains hidden text telling the agent to cancel every open order.

**Name the threat.** This is prompt injection, in which instructions concealed in content the agent reads try to direct it. Claude models, `claude-sonnet-5-5` included, are inherently resilient to it. The team still plans for a successful attempt, since model behavior does not count as a security control.

**Contain the untrusted input.** The team cuts the agent down to the smallest tool set, keeps ticket text away from powerful tools, and puts risky actions such as cancellation behind approvals.

**Check the custom tool.** The cancellation tool runs in the shop's application, outside the sandbox. The shop's code limits it, and the tool's permission policy limits it only if that code acts on the outcome of each call. The team confirms that its handler does so. Managed Agents settings do not secure custom tools, nor the shop's MCP servers or self-hosted infrastructure.

**Consider the credential.** A different ticket might trick the agent into running a script. Sandbox code can use a credential, so the script could send the agent's key to an outside host or read all customers' orders with it. The team stores the credential in a vault, which keeps the secret outside the sandbox, turns on limited networking, and relies on approvals here as well.

**Reduce the key itself.** Nothing in these settings changes what the key is permitted to do, so the team narrows its permissions at the service that issued it.